**Commercial terms and Claude Code training**

Claude Code used under commercial terms is not a source of training data by default. Anthropic does not train generative models on the code or prompts that commercial users send to Claude Code. Commercial users are those on Team and Enterprise plans, the API, third-party platforms, and Claude Gov. There is one exception: a customer can choose to provide its data to Anthropic for model improvement, and the Development Partner Program is one example of doing so.